How the Zoom Meeting SDK for web is loaded decides which object an app receives: npm is the route to `ZoomMtgEmbedded`, while the CDN supplies `ZoomMtg`. An app that loads from the CDN but writes against the Component View API is therefore asking for something that the CDN does not provide. The Meeting SDK troubleshooting guide in the partner-built Zoom plugin for Claude gives this mismatch as the possible cause of the error `ZoomMtgEmbedded is undefined`.